**Porting agent configuration code between SDK languages**

Code for Claude Managed Agents (beta) that moves from one SDK to another needs its field names adjusted. Go and C# agree on `Tools`, `Model`, `System`, `Skills`, `AllowedDomains` and `BlockedDomains`, but they part ways on MCP servers: Go writes `MCPServers` and C# writes `McpServers`. Java and PHP share the camel-case forms `mcpServers`, `allowedDomains` and `blockedDomains`. Ruby's exception is `system_`. These variants correspond to the fields `tools`, `model`, `system`, `skills`, `allowed_domains`, `blocked_domains` and `mcp_servers`.